A Claude API rate limit of 60 RPM (requests per minute) does not promise that all 60 requests can be sent at once. Rate limits can be hit over intervals shorter than the stated period, and 60 RPM might be enforced as 1 request per second. As a result, a short burst of requests can exceed the limit and trigger rate limit errors.